**How much time should I spend on logs during an MCP tunnel compromise?**

*I'd like a thorough capture before we shut down our Claude Enterprise tunnel stack. Where do the logs go, and how long can I take?*

Spend 1 minute at most. Save the logs to `~/tunnel-logs.txt`, and choose a different file name for each further install or project.

These files can hold sensitive data, so copy each one to a safe system. The copy must not hold up the next step, which is stopping the stack as soon as an Owner has archived the tunnel. If you haven't copied the files by that point, stop the stack first and copy them right afterward.